Partway through a long load test with many sessions, Lucía sees call errors from her OAuth-protected MCP server, around the time the access token expired. Her server rotates refresh tokens, and she wants to know whether each session signed in separately.

They did not. The extra connections that the MCP Inspector opens with `--load-connections <n>` (HTTP and SSE only) reuse the first connection's OAuth token and never start a sign-in of their own.

That sharing carries a known risk. Against a server that rotates refresh tokens, two connections refreshing an expired token at the same moment can lose a refresh, and the loss shows up as call errors. When Lucía reads the summary of such a run, she should consider a lost refresh as a possible cause of those failures before blaming the tool under load.